**What `plot_performance` draws**

The `plot_performance` helper, written in Python for the Claude Cookbook guide "Retrieval augmented generation" (July 2, 2024), puts several retrieval augmented generation (RAG) methods side by side in a grouped bar chart made with matplotlib and seaborn. It first sorts the results in ascending order of `end_to_end_accuracy`. Each metric on the x-axis then gets one bar per method, every bar is labeled with its value to two decimals, and the y-axis always runs from 0 to 1.

```python
results.sort(key=lambda x: x["end_to_end_accuracy"])
plt.figure(figsize=(14, 6))
sns.set_style("whitegrid")
plt.ylim(0, 1)
```